Dmitri's script hands a Zoom account over to a new owner and then prints the account's domains for a handover note. He had planned on one permission for editing account info and wonders whether it covers both steps.

The classic OAuth scopes reference in the Zoom plugin (Anthropic's knowledge-work-plugins repository) shows that the lists split unevenly. "Update the account owner", "Upload virtual background files" and "Delete virtual background files" appear under both `account:master` and `account:write:admin`. "Get account's managed domains" and "Get account's trusted domains" appear under `account:master` and `account:read:admin`, but not under `account:write:admin`. Going by these lists, `account:write:admin` matches the ownership change and leaves out the domain lookups. Dmitri can pair it with `account:read:admin`, or look at `account:master`, described as "View and manage sub accounts", which lists both kinds of call.